Correcting a bad config did not bring a crash-looping NVIDIA OpenShell 0.1.2 gateway back, as the openshell-policy project in Anthropic's claude-quickstarts repository recorded. The restart failed with:

```
failed to create extractor container …: Conflict. The container name "/openshell-supervisor-extract-1-0" is already in use
```

The cause was a stopped extractor container remaining from one of the earlier failed attempts, and manual removal was required. In its ISSUES.md the project said OpenShell should either clean that container up when startup fails or reuse or replace it next time. The leftover's name was `/openshell-supervisor-extract-1-0`.